**Q: We're building an admin toggle that flips a Claude Tag Bundle's domain entries between blocked and allowed. Since omitted fields are preserved, sending just `{"action": {"type": "allow"}}` should be enough, right?**

Not for a switch. Omitted fields normally keep their values when you update a domain entry through the Claude Tag API (beta, Claude Enterprise organizations only), but changing an entry between allow and block has an additional rule. The request that carries the new `action` must also carry three `match` fields: `ports`, `methods`, and `path_patterns`. The rule applies in both directions, so your toggle needs them for block-to-allow as well as allow-to-block.

If they aren't in that same request, the API returns `400` with no error code, so your handler has no code to branch on. Check for the three fields before your toggle sends anything.